**My harness rewrote an earlier message and Claude Mythos 5.2 rejects the request. Is there a setting that lets it through?**

One setting does: `prefix_mismatch_behavior` set to `"drop_block"`. Claude Fable 5.2 and Claude Mythos 5.2 enforce the prefix check on every account, meaning each replayed `thinking` block must follow an unchanged conversation. When an edited history is sent with such blocks, `"drop_block"` is the only mode that avoids a 400; both `"error"` and leaving the field unset fail. The cost is the reasoning itself: blocks that fail the check are dropped with reason `prefix_binding_mismatch`. That drop was observed on the Claude API with Claude Fable 5.2.